Doubt about scope accounts for three of the reasons to escalate a litigation hold notice instead of templating it: the preservation scope is unclear, disputed or potentially overbroad, there are questions about whether certain data falls within it, or a custodian (someone who must preserve data) objects to it. Four other reasons apply too. The matter may carry criminal liability, earlier holds exist for the same or a related matter, ongoing business operations may be significantly affected, or the hold conflicts with regulatory deletion requirements. Anthropic's Legal Productivity Plugin sets out these discovery hold triggers in its legal-response skill.